**Why a long-lived SPIFFE token is rejected**

A workload that presents a two-hour identity token to Anthropic's token-exchange endpoint is refused when the federation issuer keeps its default maximum lifetime of 1 hour. Every SPIFFE implementation federating with the Claude API faces this check, which compares the token's lifetime with the maximum configured on the issuer. SPIRE users have two places to inspect: a lifetime override on the workload's registration entry, and the server setting `default_jwt_svid_ttl`. Neither may go above the issuer's maximum.